**One of my MCP tools now jumps to the background the moment Claude calls it. Why, and can I make Claude Code just wait for it?**

That is MCP task support, which Claude Code 2.1.319 added in the terminal. An MCP server can choose to run a tool call as a task. When it does, Claude Code moves the call to the background right away and tells Claude the result once the task finishes.

If you prefer the call to block, the same release added the `CLAUDE_CODE_DISABLE_MCP_TASK_BACKGROUND` environment variable. With it, Claude Code waits for the MCP task inside its tool call instead of sending it to the background immediately.